To work out which plugin release and which security scan an override concerned, read five string fields on the event from Claude's `GET /v1/compliance/activities` feed. The scan whose verdict was overruled, or whose allowance was revoked, is in `scan_id`. The version appears twice: once in the form the scan reported (`plugin_version`) and once as an identifier (`plugin_version_id`). The plugin and its marketplace are given by `plugin_id` and `marketplace_id`. These fields belong to the `claude_plugin_security_scan_override_updated` activity.